**`sudo chown 65532:65532 data`**

`sudo chown 65532:65532 data` gives the `data/` folder to UID `65532`, the non-root user that the MCP tunnel containers run as. They need write access to that folder. The command is the last of three that prepare the deployment directory in the programmatic-access Docker Compose install of MCP tunnels on Claude Platform, a research preview. The first creates `config` and `data` under `mcp-tunnel`, and the second moves into the project.

```bash
mkdir -p mcp-tunnel/{config,data}
cd mcp-tunnel
sudo chown 65532:65532 data
```